The owner of a small playground-equipment firm has answered six government bid notices this year and lost every one. He responded promptly each time and believes his product was the strongest, so he wants to understand why he keeps finishing second.

Pursuit, a plugin listed in the Claude marketplace, offers its own explanation. According to its listing, by the time a government RFP (request for proposals) is posted, it is "usually wired for a vendor who has been in the room for months." Pursuit says this favors relationships over merit. The qualifier is "usually," and the claim is Pursuit's.

On that reasoning, the posting date is often too late to begin. Pursuit's stated response is to surface verifiable buying intent 6-18 months before a solicitation exists, so that a seller learns of the opportunity earlier.